`client.beta.organization.connectorRequestBlocks.retrieve` and `client.beta.organization.connectorRequestBlocks.list` are the read methods for connector request blocks in the Anthropic TypeScript SDK, and both are beta. `retrieve` takes a `directoryConnectorID` plus a parameters object, calls GET /v1/organizations/connector_request_blocks/{directory_connector_id}, and returns one `BetaConnectorRequestBlock`. `list` takes only the parameters object, calls GET /v1/organizations/connector_request_blocks, and returns a `BetaConnectorRequestBlocksPageCursor`. The code assumes that `client` is an SDK client.

```ts
const block = await client.beta.organization.connectorRequestBlocks.retrieve(
  directoryConnectorID,
  { ...params },
);
const blocks = await client.beta.organization.connectorRequestBlocks.list({ ...params });
```